**We're moving a chat UI to Claude Sonnet 5.6. Will the reasoning summary appear line by line as the model works?**

*Our design has a little panel that fills with the summary during thinking, and I want to check before we commit to it.*

It won't fill during thinking. On Claude Sonnet 5.6 and Claude Opus 5.6, the Claude API delivers the summary for a `thinking` block only once the reasoning in that block is over. The summary is the text that the block's `thinking` field holds when `display` is `"summarized"`. You can't change the timing, because no request setting makes these two models stream the summary while Claude thinks. For a panel that needs content during the wait, request thinking titles with `display: "titles"`, or show the beta estimated token count.